At 14:10, Lena's service began failing every signature check on the calls that carry her company's Claude prompts for inspection. She deployed nothing that day and wonders whether the shared secret changed.

Her service is the endpoint for Inference hooks, which send prompts to the organization for a verdict. The Compliance API activity feed records each time a request signing secret is generated for that configuration:

```
GET /v1/compliance/activities?activity_types[]=inference_hooks_signing_secret_generated
```

The `inference_hooks_signing_secret_generated` activity (InferenceHooksSigningSecretGenerated) has a `rotated` boolean. True means the generation replaced an existing secret, and false means it created the organization's first one. Replacing a secret invalidates the previous one immediately, so an activity with `rotated` true just before the failures would explain them. Its `actor` field shows who generated the secret.